**The seat type selector when adding a Claude Team plan member**

The seat type selector that appears while adding a new member to a Claude Team plan lists only the seat types (Standard or Premium) that the plan already owns. If every seat of the chosen type is assigned, a prompt asks to purchase one, so a seat can be bought in the middle of adding the member. Purchasing seats is limited to Owners and Primary Owners.